A developer at an online furniture shop is sketching a nightly script. It would record which support-agent sessions were already reviewed for risk, so that the shop doesn't pay to review the full history each night. The agents run on self-hosted Claude Managed Agents.

Risk detection, the self-hosted Managed Agents feature that reviews agent sessions in checks, already works incrementally. After a first check that covers the last 28 days, a daily check reviews new and changed sessions since the last check.

Two kinds of session count toward a day's usage. A session that began since the previous check is new. An older session that has changed since then is also reviewed. Her cost estimate should include both kinds, because each review calls Claude Haiku 5.5 through the server's inference provider, and the provider bills the shop for those calls.